An analytics developer wants one table showing HTTP status, request ID and token counts for every Messages API call his chatbot makes. He currently joins web-server logs to a homemade usage log.

The OpenTelemetry span `anthropic.messages.create`, emitted by both the Anthropic SDK and the Claude API, holds both groups of data. It has the request span attributes, which include `anthropic.request.id`, `http.request.method`, `http.route`, `http.response.status_code` and, for a failed request, `error.type`. It also has the token usage attributes, such as `gen_ai.usage.input_tokens`, `gen_ai.usage.output_tokens` and `gen_ai.usage.cache_read.input_tokens`. The SDK's version of the span additionally carries the attributes that every SDK span for a request has. His table should allow empty cells: the status code is absent when there was no response, and SDK token counts can be absent for failed or canceled requests.